Claude Fable 5.1 showed a steep curve with a diminishing last step on Humanity's Last Exam (without tools), according to Anthropic. At low effort, the setting for how hard Claude works, it scored about 53% for about $0.30 per question. At max effort it scored about 61% for about $2.23. The final step up to max added about half a point for 46% more cost, and that gain was inside the benchmark's run-to-run noise.